**Quick check on the Zoom plugin's iOS reference flow: role and token policy goes with the backend rather than the coordinator, correct? And what do the other stages go with?**

Correct. In the reference flow of the iOS architecture guide in the Zoom plugin's Meeting SDK skill, each of the four stages is paired with one concern, and role/token policy is paired with the Backend Sign Service. The Meeting Coordinator goes with a local state store. The iOS UI is matched with user intents, while the final stage, the Meeting SDK, is matched with SDK delegates/events. This guide belongs to the Zoom plugin, a partner-built Claude plugin in Anthropic's knowledge-work-plugins repository.